**I approved a custom tool call and nothing ran. Doesn't approval execute it?**

I assumed Claude Managed Agents takes over once I say yes. I'm also curious what the agent sees when I say no.

**Answer:** For a custom tool, approval doesn't execute anything. In Claude Managed Agents (beta), sending a `user.tool_confirmation` event with `result` set to `"allow"` lets the tool run, but custom tools run in your own application. You still have to execute the approved call and send its result.

With `"deny"`, the tool doesn't run. The agent gets a tool result saying the call was rejected, and that result includes your `deny_message`, the text explaining the denial. The session continues after you have resolved all blocking calls, so check for others still waiting on you.